The old client-side compaction option of the Claude SDK tool runner (beta, the automated tool-calling loop) no longer exists from Python SDK 1.0.0, nor in the TypeScript and Ruby releases that send API version `2026-10-21`. Two alternatives remain. Server-side compaction uses the beta `compact-2026-01-12` with a `compact_20260112` edit in `context_management`. On-demand compaction uses the beta `compact-2026-09-04` with `compact_before_next_turn()` (`anthropic` 1.7.0 and later) or `compactBeforeNextTurn()` (`@anthropic-ai/sdk` 0.127.0 and later).